`costBasis` is a string key in `ModelUsage`, the per-model entry type of `ResultMessage.model_usage` in the Python Agent SDK. It names the price table that priced the model's latest request: `list` for list price, `managed` for a `modelPricing` table, or `unknown` when neither matched the model ID. It requires Claude Code v2.1.246 or later. The key is not always present and is not declared on the TypedDict, so read it with `.get()`.

```python
basis = entry.get("costBasis")  # entry is a ModelUsage value
```